**Missing Qt symbols (Zoom Video SDK for Linux)**

"Missing Qt symbols" is a linker error entry in the build-errors guide of the Zoom plugin, a partner-built Claude plugin in Anthropic's knowledge-work-plugins repository. When a Zoom Video SDK for Linux build fails at link time this way, the plugin's solution is to link five Qt5 libraries alongside the SDK's own `videosdk` library:

```cmake
target_link_libraries(${PROJECT_NAME}
    videosdk
    Qt5Core Qt5Gui Qt5Network Qt5Qml Qt5Quick
)
```